**`final.content` and answer extraction**

`final.content` is the list of content blocks in the last message that Claude returns in the Claude Cookbook zoom-tool recipe, which uses the Anthropic Python SDK's `client.beta.messages.tool_runner`. The recipe builds the answer by filtering for blocks whose `type` is `"text"` and joining all of them with newlines. It takes every such block because a long answer can arrive in several, and the last one does not always contain the answer.

```python
final = runner.until_done()
answer = "\n".join(block.text for block in final.content if block.type == "text")
```